To evaluate each retrieval method from the notebook `guide.ipynb`, Anthropic's claude-cookbooks Retrieval Augmented Generation (RAG) cookbook gives every method its own custom Promptfoo provider in place of a standard LLM provider. The prompt side stays minimal: the evaluation skips writing a new prompt each time and merely hands `{{query}}` to each of those retrieval providers. This arrangement makes up the cookbook's retrieval evaluation.